`anthropic_federation_rule` in the Anthropic Terraform provider defines which workloads may act as a service account on the Claude API. This rule applies when a push to a repository's main branch starts a GitHub Actions run. It matches on claims, since GitHub Actions writes the token's subject in more than one format.

```hcl
resource "anthropic_federation_rule" "deploy" {
  name      = "research-deploy"
  issuer_id = anthropic_federation_issuer.github.id
  match = {
    claims = {
      repository_id       = var.github_repository_id
      repository_owner_id = var.github_repository_owner_id
      ref                 = "refs/heads/main"
      event_name          = "push"
    }
  }
  oauth_scope = "workspace:developer"
  target = {
    service_account = { service_account_id = anthropic_service_account.ci.id }
  }
  workspace_id = anthropic_workspace.research.id
}
```